The developer of a language-tutoring app hears that lessons sometimes stall, and finance wants to know which feature uses the most tokens. Her current method is a spreadsheet of timestamps copied from server logs, and it can't tell her whether the conversation drill or the essay grader sent a given call to Claude.

OpenTelemetry traces from the Claude API and the Anthropic SDK answer these questions. A trace records one request's whole path through a system, and each Claude request can appear inside the application's own traces, linked to the user or feature that sent it. She can use the traces to debug failed or slow requests and to track token spend and latency. The same traces also let her build evals from real traffic. She turns tracing on through SDK setup in code, through an API tracing destination, or with both.